**Q: My script builds the text I want to send to a Claude Code cloud session, and I'd rather not pass it as a command-line argument. Will the CLI read it from a pipe?**

It will. When you send a follow-up to a running Claude Code cloud session, the `claude` CLI accepts the message on stdin as an alternative to the argument form. These two commands send the same message:

```bash
claude -p "your message" --cloud <session-id>
echo "your message" | claude -p --cloud <session-id>
```

Leave the message argument out in the piped form and keep `-p`, `--cloud`, and the session ID. The CLI queues the message into the session and exits without waiting for a reply. The machine running the script must be logged in with `claude auth login`.